**Q: Someone posted an update in Slack and I just want to show that I saw it. Can the Slack plugin drop an emoji on it for me?**

Its tools cannot do that. The slack-messaging skill, in the partner-built Slack plugin of the anthropics/knowledge-work-plugins repository, recommends emoji reactions instead of reply messages for simple acknowledgments, so a reaction is the right choice for your case. It also notes, however, that the MCP tools, meaning the Slack MCP server tools through which the plugin works with a workspace, can't add reactions. The skill therefore directs Claude to suggest that the user add the reaction manually, if appropriate.